Marisa runs operations for a small furniture importer, and her developer colleague Tom keeps getting asked to build "something that can deal with our spreadsheets." Before writing an agent from nothing, Tom wants to study a working example of one that is specialized for Excel work.

The anthropics/claude-agent-sdk-demos repository, which collects demos for the Claude Agent SDK, has such an example. Its `excel-demo/agent` folder contains an Excel-specialized agent, and that agent works with spreadsheets by using the xlsx skill. The skill is a set of files that gives the agent its spreadsheet abilities, such as creating, reading and modifying spreadsheets. Tom should open `excel-demo/agent` to see how the agent is put together, then look at the xlsx skill files in `.claude/skills/xlsx/` inside that same folder.